**Reading a 401 `authentication_error` on a customer token**

`authentication_error` (HTTP 401), returned to a Claude API request that carried a customer's access token, says that the token is no longer valid. In linked billing, the Claude Platform beta for charging a customer's Claude organization, there are three causes: expiry, replacement by a refresh, or revocation. Two remedies apply. Resend using the newest access token that you hold for that customer, or refresh the OAuth tokens first.